Moving a Claude Enterprise MCP tunnel to new infrastructure works by adding an install of the tunnel stack on the new cluster or host and then taking out the old one. For that second half, you want the tunnel and its connectors to stay in place, so you follow the steps for removing one cluster or host. If the install you are retiring is the only one left, use tunnel removal instead.